**Q: My cookbook notebook prints pages of install logs and a couple of stack traces. Should I hide all of the output before submitting it to claude-cookbooks?**

Hide some of it, but keep the useful parts. The cookbook-audit skill in the anthropics/claude-cookbooks repository, which guides notebook reviews, says to remove extraneous output with `%%capture`. Three kinds count as extraneous: pip install logs, which should always be suppressed; verbose debug statements; and lengthy stack traces. The stack-trace rule has an exception: keep the trace if the notebook is demonstrating error handling. The skill also asks you to show relevant output, namely API responses that demonstrate functionality and examples of successful execution. So your install logs go, and your stack traces go unless they illustrate error handling.